**How permissions work for custom Claude widgets**

A custom widget in Claude for iOS (beta, on the Pro, Max, and Ultra plans) can draw on four kinds of resources that need consent: a connected app, also called a connector; your location; Claude; and outside websites. A widget that uses any of them waits until you tap "Allow" in the Claude app. Once allowed, it can use them even while the app is closed. When the "Allow" sheet reads "Can read and make changes," a button in the widget can alter things in the connected app, such as archiving an email.

Each widget is limited to one connected app, although a scheduled task can combine content from more. You are responsible for following the terms of the services that the widget uses, including any limits on automated access.

Content that arrives indirectly is treated differently. A widget that receives an app's content from a scheduled task or a chat doesn't ask. A scheduled task can use most apps connected to Claude, including ones connected later, and deleting the task stops new content. Deleting the widget clears its content from the widget, but copies may remain elsewhere, such as the chat where it was made.

To withdraw access to a connected app or Claude, open the widget in Artifacts, tap "···," then "Permissions," and turn off the switch. For a connected app, tap "Pause widget and delete data"; the widget loses its saved data. On the web, open the menu on the widget's title, then "Details," then "Permissions." The widget stops at once on the device in use. Other devices stop it the next time it tries to use the app or Claude, or when the Claude app opens. It then says "Update in Claude."